Rosa organises a weekly five-a-side football game and already uses Claude to plan the rota. She wonders whether the same conversation could also handle the money that moves between her and her teammates, without giving an assistant free access to her account.

Versine, a plugin listed on the Claude marketplace, is made for this kind of need. It lets a user send money to friends, request money from them and split costs, all from within Claude. On the question of control, Versine's listing says that "every payment is approved by you in the Versine app." Rosa would add the plugin through the listing's Add to Claude link, ask Claude for the payment or split she wants, and then give her approval in the Versine app herself.